**Five tools for handling shareable documents from Claude**

Five tools cover the handling of shareable documents in one Claude marketplace plugin, with one tool name for each kind of action. Publishing corresponds to `publish_document`, retrieval to `get_document`, listing to `list_documents`, editing to `update_document` and removal to `delete_document`. Four of the names end in the singular "document", while `list_documents` uses the plural. This set of tools is provided by grtwo-docs, a plugin listed on claude.com for publishing and managing documents directly from Claude.